**Q: I assume project-artifact only lists PRs that I opened myself, so a bot's PR on one of our branches would be missed. Right?**

That's mistaken. The project-artifact skill gathers open pull requests with two queries, one by author and one by branch prefix, then takes their union and removes duplicates by PR number:

```bash
gh pr list --repo <repo> --state open --author <author> \
  --json number,title,url,headRefName,isDraft,mergeable,reviewDecision,reviewRequests --limit 100
gh pr list --repo <repo> --state open --search "head:<prefix>" \
  --json number,title,url,headRefName,isDraft,mergeable,reviewDecision,reviewRequests --limit 100
```

The second query exists for your case: it picks up PRs that bots or teammates opened on the project's branches. Both request the same JSON fields and cap results at 100.